To deny a tool operation in Claude Code and announce it in Slack, a hook can post to a webhook before exiting. The script takes the tool's name from the `.tool_name` field of its JSON input using `jq -r`, sets `decision="blocked"`, and sends a message saying the hook blocked that tool's operation:

```bash
curl -X POST "$SLACK_WEBHOOK" \
  -H 'Content-Type: application/json' \
  -d "{\"text\": \"Hook ${decision} ${tool_name} operation\"}" \
  2>/dev/null

echo '{"decision": "deny"}' >&2
exit 2
```

The denial goes to stderr and the exit code is 2. This is the Slack Notifications example in `references/advanced.md` of the plugin-dev plugin's hook-development skill.